**Where does the merchant agent in anthropics/commerce-agents get campaign numbers, and how does it decide whether a campaign did well?**

The marketing-campaigns skill directs Claude to take spend, revenue, return and status from the `get_campaign_performance` tool, and the figures must have been fetched in the current conversation. Those figures are then read against the goal stated by the operator, the staff member working with the agent. If no goal has been given, the skill has Claude hold off on a verdict and ask what the campaign was for before calling it good or bad.